**How Prompt Length Affects Latency on the Claude API**

Every uncached input token has to be read before the model writes anything, so prompt length feeds into time to first token (TTFT), the wait until any response appears. A Claude Cookbook test published on November 2, 2026 measured the size of this effect. It asked for one-token replies to new, uncached prompts and kept the fastest of three runs. As the prompt grew from about 17,000 to 200,000 tokens, Opus 5.5 went from 0.52s to 0.96s, Sonnet 5.5 from 0.44s to 0.94s, and Haiku 5.5 from 0.50s to 1.02s. Each model added about half a second, or roughly a quarter of a second per 100,000 input tokens.

Whether that matters depends on what the product is judged on. The same cookbook measured two products on a baseline of Opus 5.5 at medium effort. Its phone line had a p90 TTFT of 0.70 seconds, and half a second is a large share of that. Its chat agent had a p50 of 6.1 seconds per task, most of it spent writing output, so prompt length was a small part of the wait. Trimming the prompt is therefore a significant lever mainly for near-real-time products.

Sending fewer tokens takes one of three forms: trimming the prompt, deferring context until the model needs it, or making access to large context efficient. Any of them can add an extra call or more tokens downstream, so an eval should decide the input shape.

When all of the input is necessary, prompt caching is the next option. An agent resends its tools, system prompt and conversation history on every call. Caching stores content the model has already seen so that later calls skip reprocessing it, which makes it a lever for cutting TTFT.